Claude Sheets, the beta spreadsheet inside Claude (Pro, Max, Ultra, Team, and Enterprise plans), lets Claude do structural work in a sheet. Claude can add tabs, write formulas that work across tabs, apply formatting and conditional formatting, and add dropdowns, checkboxes, and charts. The formulas remain in the cells, which lets you see and check how each number was calculated. While Claude changes a sheet, every edit is outlined as it lands, so you can tell what changed.